Refused requests in a real-estate listing writer go onto a queue that drains every 15 minutes, on a worker that uses a different workspace. None of the retries get the expected discount.

The queue breaks two limits of fallback credit, the Claude API beta (`fallback-credit-2026-07-01`) in which a refusal returns a token so that a retry on another model doesn't pay to cache the conversation twice.

| Limit | Value | When broken |
| --- | --- | --- |
| Lifetime | 5 minutes from the refusal | 400 error, or `expired` |
| Scope | The organization and workspace that got the refusal | 400 error, or `wrong_organization` or `wrong_workspace` |
| Uses | Any number in the lifetime; 1 if from a message thread | 400 error, or `expired` |

The named values are `reason` strings in `usage.fallback_credit`. The developer should retry promptly from the same workspace. Outside message threads, resending the token inside the window is allowed.